**Love the answers, want them sooner**

*We've tuned everything around Claude Opus 5.5 and would hate to swap models. Is there some turbo option? Someone suggested killing the reasoning step to save time.*

The feature you're after is called fast mode. It gives faster output from Claude Opus 5.5, so you stay on the same model. The trade-off is cost: fast mode comes at premium pricing, so don't budget it at the base rates of $4 input and $20 output per million tokens.

The suggestion to remove reasoning won't work. Adaptive thinking, where the model decides how much to think, is always on for Claude Opus 5.5 and can't be turned off. You can only adjust its depth, using the effort parameter.